Looking for a lifetime input while creating a Microsoft Entra issuer in the Claude Console wizard will turn up nothing, because the wizard has none. It creates the federation issuer with `7500` seconds, while Azure managed identities need `86400`. The change has to come after creation, and it means that a leaked Entra token can be exchanged for longer. Two routes update `max_jwt_lifetime_seconds`: an Admin API update to the issuer, or an edit on the **Issuers** tab at `platform.claude.com/keys/workload-identity`.